Subagents in Code tab sessions changed in Claude Desktop v3.1623.0 (2026-10-20) for third-party (3P) deployments. They now run in the background even when Claude asks for the foreground, which means that they keep running after the user presses Stop. The same release let Claude start a fork of the conversation as a subagent.